A property-management company uses the Claude API to turn tenant maintenance messages into work orders. Its developer tried three Claude models on everyday messages about dripping taps and stuck doors, saw near-identical results, and penciled in the cheapest.

That comparison looked at the wrong slice of traffic. On typical tasks every model looks similar, so the cheapest one appears best. The bill is decided by the tasks that the cheap model fails, because a failed attempt still bills its tokens, then the retry, then whatever the failure costs downstream.

The fix is to compare the candidates on the hardest tenth of the workload: here, the rambling messages that describe several faults at once or contradict themselves. The developer runs each Claude model on that tenth and reads quality together with cost per completed task before choosing.